**Q: async-retry settings in the Zoom plugin's recording download example?**

The Recording Download Pipeline example in the partner-built Zoom plugin (anthropics/knowledge-work-plugins) passes five options to `async-retry`, the Node.js package it uses to repeat a failed transfer of a Zoom cloud recording. Four are numbers: `retries` is 3, `factor` is 2, `minTimeout` is 1000 and `maxTimeout` is 10000. The fifth is an `onRetry` callback, which writes the attempt number and the error message to the console. The options object is the second argument to `retry` inside the `downloadWithRetry` function:

```javascript
{
  retries: 3,
  factor: 2,
  minTimeout: 1000,
  maxTimeout: 10000,
  onRetry: (error, attempt) => {
    console.log(`Retry attempt ${attempt}: ${error.message}`);
  }
}
```